**Where the `mcpServers` field applies**

The `mcpServers` field of a Claude Code agent file works in both contexts where that file can run. One is as a subagent, spawned through the Agent tool or an @-mention. The other is as the main session, launched with `--agent` or the `agent` setting. In the main-session case, inline definitions connect at startup alongside servers from `.mcp.json` and settings files, under the same trust rule for the agent file's folder. A remote (HTTP or SSE) server you've used before can show the `cached` status in `/mcp` instead.